Support staff at a furniture-assembly service report only that "the assistant's tools are broken." The developer has two containers' logs open and needs to know which to read, and for what.

A request through an MCP tunnel on Claude Platform (research preview) can fail at three layers, diagnosed in this order:

1. **Outbound connection to the tunnel edge.** For a tunnel that won't connect, check the cloudflared logs first.
2. **Inner TLS from Anthropic to the proxy.** The proxy logs `tls handshake failed` when Anthropic rejects its certificate.
3. **Routing and IP validation toward the upstream MCP server (the tool server).** The proxy logs `IP validation failed: <ip> is not a private address` when the upstream hostname resolves outside the allowed ranges, which default to the RFC1918 private ranges.

The developer reads cloudflared's output first, then searches the proxy log for those two messages.